The Console UI for Claude Managed Agents is found at platform.claude.com under Managed Agents. It has a list of sessions, each being one running agent instance, and a session viewer. The viewer contains a timeline minimap, a transcript grouped by model request, and an Inspector panel. The Inspector has five tabs, named Session, Events, Tools, Resources and Threads, and it includes cost and spend against a budget. Only the Developer and Admin roles can use the session viewer.